The Meko plugin's tool list in the Claude marketplace is mostly made up of memory, conversation and datapack tools, but four tools fall outside those groups. Two carry the `artifact_` prefix, one is named for the knowledge base, which is the hosted store where Meko users upload documents, and one is named for token usage:

```
artifact_get
artifact_put
knowledgebase_search
track_token_usage
```